# Decision Guide: Choosing a Component for a Zoom Team Chat Card

A Zoom Team Chat chatbot message is assembled from components, each named by a `type` field. The message card reference in the partner-built Zoom plugin of Anthropic's knowledge-work-plugins repository sorts them by purpose: text (`message`, `header`, `styled_text`), interactive (`actions`, `dropdown`, `form_field`), layout (`section`, `fields`, `divider`) and media (`attachments`).

**When the card needs to display words**, the choice depends on formatting. Unformatted content belongs in `message`. Title text belongs in `header`, which can take a `style` object such as `{ "bold": true, "italic": false }` but does not require one. Markdown-like styling calls for `styled_text`:

```javascript
{ "type": "styled_text", "text": "**Bold** *italic* `code`" }
```

**When the reader should pick from a list**, `dropdown` provides a select menu. The options are listed in `select_items`, and each has a `text` and a `value`.

```javascript
{
  "type": "dropdown",
  "select_items": [
    { "text": "Option 1", "value": "opt1" },
    { "text": "Option 2", "value": "opt2" }
  ]
}
```

**When the reader should type something**, `form_field` supplies a text input field.

```javascript
{ "type": "form_field", "editable": true, "text": "Enter your name" }
```

**When the card should show a picture**, `attachments` displays an image with an optional link. The image address goes in `img_url` and the link target in `resource_url`. An `information` object holds a `title` and a `description`, and each of those is an object with its own `text` field.

```javascript
{
  "type": "attachments",
  "img_url": "https://example.com/image.jpg",
  "resource_url": "https://example.com/full-page",
  "information": {
    "title": { "text": "Image Title" },
    "description": { "text": "Click to view" }
  }
}
```